`/performance-review` is a command in Adspirer Marketing Analytics, Adspirer's plugin in the Claude marketplace. It produces a read-only cross-channel scorecard for the user's connected ad platforms. The scorecard shows spend, conversions, CPA (cost per acquisition) and ROAS (return on ad spend), a blended total, and the change against the previous period.

```
/performance-review
```